For an organization with the HIPAA configuration applied, the anthropics/claude-code repository offers a fuller set of managed Claude Code settings that covers sandboxing, a network allowlist, credential protections and local data retention. The reasoning behind each choice, and the edits needed before deployment, are described in `README-hipaa.md`. The two example files, which serve as `managed-settings.json` and `managed-mcp.json`, are `settings-hipaa.json` and `managed-mcp-hipaa.json` in `examples/settings`.